In Claude Opus 4.8, response length is calibrated to the task. The model forms an estimate of how complex the request is and sizes its answer to match, instead of falling back on one fixed level of verbosity. Simple lookups usually get shorter answers as a result, while open-ended analysis usually gets much longer ones.